# Decision Guide: Routine Teardown or Breach Response for an MCP Tunnel?

MCP tunnels on Claude Platform (research preview) can be taken offline through two procedures. Ask one question to choose: do you believe the tunnel token, TLS keys or proxy host has been compromised?

**No: decommission the tunnel.** Stop the tunnel stack (the components you run, such as the proxy and cloudflared), archive the tunnel in the Claude Console, then remove the stored credentials.

**Yes: follow breach response.** Stop the stack, detach the upstream MCP servers behind the tunnel, archive the tunnel, and contact Anthropic support. After that, re-provision a fresh tunnel and rotate OAuth tokens issued by the affected MCP servers. Inspect proxy, cloudflared and MCP server logs for the compromise window before the replacement goes live.

The stop command depends on the procedure and on the deployment:

| Deployment | Teardown | Suspected breach |
|---|---|---|
| Helm | `helm uninstall mcp-tunnel -n mcp-tunnel` | `helm uninstall mcp-tunnel -n mcp-tunnel` |
| Docker Compose | `docker compose down` | `docker compose down --timeout 0` |

Detaching appears only in the breach procedure. It means removing the servers from Managed Agent sessions that use them and dropping their URLs from the `mcp_servers` block of Messages API requests.

For the credential cleanup that ends a Docker Compose teardown, delete the directory holding private keys and certificates:

```bash
sudo rm -rf data
```

Keep `config/` and `docker-compose.yaml` if you intend to re-provision, since neither holds secrets. Otherwise remove them too.